A graduate student in computer security wants to spend her semester break looking for flaws in developer tools. One candidate is the program she uses to send messages to Claude from her terminal, and she would like to read the company's rules for bug hunters before she begins.

That program is `ant`, the official CLI for the Claude Platform, maintained by Anthropic in the GitHub repository anthropics/anthropic-cli. The repository's security policy has a heading called "Anthropic Bug Bounty", and the text beneath it points elsewhere for the rules. It says that the Bug Bounty Program Guidelines are defined on Anthropic's HackerOne program page:

https://hackerone.com/anthropic

HackerOne is also where Anthropic's security program is managed, according to the same policy. Because the guidelines are defined on the program page, she should go to hackerone.com/anthropic and read them there before planning her work on `ant`.